**`chat-privilege-change` (Zoom Video SDK for Web)**

`chat-privilege-change` is a Zoom Video SDK for Web event that fires when the host changes the chat privilege. The new setting is in the payload's `chatPrivilege` field, which takes values such as `ChatPrivilege.All`, `ChatPrivilege.NoOne` and `ChatPrivilege.EveryonePublicly`. In the Zoom plugin's event-handling guide, the handler extracts that field and hands it to an `updateChatUI` function:

```javascript
client.on('chat-privilege-change', (payload) => {
  const { chatPrivilege } = payload;
  // ChatPrivilege.All, ChatPrivilege.NoOne, ChatPrivilege.EveryonePublicly
  updateChatUI(chatPrivilege);
});
```